**Q: What's the downside of leaving `CMA_SANDBOX_WORKSPACE_KEEP=0` in place after a rollback of self-hosted Claude Managed Agents?**

Disk space is the thing to watch. That Docker Compose setting turns off idle cleanup, the feature that deletes a session's `/workspace` files once the session has been idle for a set time. On Kubernetes, the equivalent is `dispatcher.retentionDays` set to `0`. With cleanup off, idle sessions keep their files, so monitor your storage for as long as it stays off.

Don't restore the limit early just to reclaim space. Keep cleanup off until you upgrade again if you run 0.17.x or earlier. After a database restore, keep it off until your usual idle limit, such as 7 days, has passed. Copy the files that you want to keep before you reapply the limit.